**We have a new vendor wallet that we haven't paid yet. I believe I can still add it to the TRES address book through an import. Correct?**

Correct. According to the tres-import-contacts skill in the TRES Finance plugin for Claude Code, both mutations it uses work for addresses that TRES has never seen in a transaction. `setCustomAccountName`, which sets the contact name, and `setCustomAccountNameLabelTags`, which sets the tags, create the address book entry regardless of transaction history. Put the vendor's wallet in the Contact Address column of your CSV or XLSX file, fill in Contact Name, and optionally add a tag such as `Vendor`. The row is imported like any other.